Saving a copy of a doc that someone else shared is possible even with view-only access, for most docs, and the same holds for commenters and editors. Invited people from another organization can do it too. The way they keep a copy is by exporting it, and the product that allows this is Claude Docs, following Anthropic's update of December 2, 2026.